**Q: I'm new to this. I called `rewindFiles()` on my Mac with the sandbox on, and a few files came back marked as skipped. Did I break something?**

Probably not. Version 0.3.326 of the Claude Agent SDK for TypeScript changed `rewindFiles()` so that, when the sandbox is on, it leaves some files untouched and reports them as skipped. The change applied to macOS, Linux and WSL, so your Mac is covered. A skipped file was not rewound, which means that it is still in the state it was in before the call. On those platforms, an app that has the sandbox on should look at what `rewindFiles()` reports as skipped and not assume that every file was restored.